Shopping by Supraise covers US retailers and shows its prices in USD. The plugin lets Claude search major stores in the United States, among them Amazon, Walmart, Target and Best Buy. The seller prices on the product cards that Claude displays in the chat are therefore given in US dollars.